Routes tell the Claude Enterprise MCP tunnel stack where each Model Context Protocol (MCP) server lives. A route points to the server's internal HTTP or HTTPS URL, and the name you give it becomes a subdomain of the tunnel domain. Every tunnel has its own domain, such as `abc123.tunnel.anthropic.com`. Naming a route `docs` for a server whose path is `/mcp` produces this connector URL:

```
https://docs.abc123.tunnel.anthropic.com/mcp
```